The non-promptable classification is available to a domain or company-data assistant on Claude Platform only when the product does three things together. It answers solely from sources the developer controls. It checks each reply against those sources. It declines everything else. Such an assistant is a Claude-based product that covers one field or a company's documents. If its end customers can ask in their own words and get Claude's answers as written, it belongs to the other class, promptable, however narrow its subject is.